**When a comparison on an error's type never succeeds**

A Ruby check against the string `"rate_limit_error"` fails even when the Claude API sent that error type, because the Ruby SDK gives symbols for both `type` and `error_code`. Compare with a symbol:

```ruby
begin
  # Claude API call
rescue Anthropic::Errors::APIStatusError => e
  if e.type == :rate_limit_error
    # matched
  end
end
```

Java has a different catch. The value comes wrapped and has to be unwrapped before any comparison, since the Java SDK's `type()` and `errorCode()` both hand back an `Optional`.